**Checking on a single dream**

Where a job stands, which memory store holds its output, and how many tokens it has used can all be checked with one request in the Claude API's beta Dreams API. The job is a dream, which reorganizes a memory store asynchronously using past sessions. The caller puts the dream's ID in the path of the Get a Dream operation:

```
GET /v1/dreams/{dream_id}
```